**With extended thinking marked deprecated, is there any Claude model left where a fixed budget is still the correct choice?**

Yes, on models that lack adaptive thinking. Claude Haiku 4.5 and Claude Opus 4.5 support only extended thinking, meaning `thinking.type` set to `"enabled"` with a fixed `budget_tokens` amount. Keep the budget on those two until you move to a model that offers adaptive thinking, where `output_config.effort` governs depth instead. Note that Claude Opus 4.5 is itself a deprecated model, and Anthropic's model deprecations page lists its retirement date and replacement. Elsewhere the budget is the wrong default: Claude Opus 4.6 and Claude Sonnet 4.6 accept it only as a deprecated setting, and Claude 4.7 and later models refuse `"enabled"` with a 400 error.